To learn how a background job was doing, the developer of a newsroom fact-checking tool sent the agent a chat message every minute asking "are you done yet?" The job checks claims across a long investigation, and the agent handles it by writing a script that starts many agents and combines their findings.

In Claude Managed Agents, that is a dynamic workflow, a beta feature. A self-hosted server executes the script in the background as a workflow run. A workflow run has states and events, and a client application can follow them. His newsroom app can track the run itself and show editors its status from those states and events, which replaces the repeated questions to the agent.

Background tracking matters here because these jobs can be long and large: by default, one run can start 1,000 agents and can last about a day.